There are three ways a recipient loses a Claude plugin that a colleague shared on a Team or Enterprise plan. If the recipient leaves the organization, everything shared with them is removed automatically. If the owner deletes the plugin, it vanishes for all recipients. If the owner wants to cut off only one person or one group (groups are Enterprise only), the removal takes effect immediately: the owner opens the "..." button beside the plugin, chooses "Share," and clicks the "x" next to that person or group.